**App configuration in the Zoom App Marketplace**

App configuration in the Zoom App Marketplace developer portal has four sections, according to the Marketplace reference in the Zoom plugin, a partner-built Claude plugin in Anthropic's `knowledge-work-plugins` repository:

- **App Credentials** holds the SDK Key/Secret and the Client ID/Secret.
- **Scopes** is where OAuth permissions are configured.
- **Feature** enables the Meeting SDK, the Video SDK and Webhooks.
- **Activation** makes the app installable.